A vendor builds a data loss prevention scanner that inspects what Claude sends to connectors, and the scanner reads only tool call arguments. In one customer's cloud sessions, long text it expected to see is absent from those arguments. The transcripts come from the Compliance API's remote session messages endpoint (`/v1/compliance/apps/sessions/remote/{session_id}/messages`) for Claude Enterprise organizations.

In some organizations, Claude can pass connector text through a file instead of writing it in the conversation. When that happens, the `tool_result` block normally ends with extra `text` entries that hold the text. The scanner needs to cover both places, `tool_use` inputs and `tool_result` content, including those trailing entries. This applies to remote sessions. Transcripts of local sessions, which run on users' machines and come from `/v1/compliance/apps/sessions/local`, do not include these entries.